**Q: Command line for the morning-plant-pulse engine? And which day does it report if I don't pick one?**

The engine of the morning-plant-pulse skill in the Claude for Manufacturing plugin is `pulse_compute.py`, run like this, with the bracketed flags optional:

```
python3 -I ../scripts/pulse_compute.py --exports exports --out pulse-output \
  [--day 2026-08-31] [--profile <profile_path>] [--rates <rates_path>] [--diagnoses exports/diagnoses] \
  [--manifest columns.json] [--run-time 2026-09-01T04:10:00-04:00] [--tz America/New_York]
```

`--day` is the production day you are asking for. When it is left out, the engine first uses the `Production day` named in the plant context. Failing that, it takes the latest day that the plan, output and downtime exports all cover. Either way, it says which day it used.